**Design note: adding a second Idira SWA workload with its own Claude API access**

*Context.* One service already calls the Claude API through Workload Identity Federation, exchanging a JWT-SVID (a short-lived JWT holding a SPIFFE ID) from Idira Secure Workload Access (SWA) for an access token. A new Python service needs different access.

*Identity.* We create a new federation rule and a new Anthropic service account, which keeps to one rule per service account. We set `token_lifetime_seconds` on that rule to limit how long its access tokens last.

*Token delivery.* We want the JWT-SVID held in memory, so we pass the SDK a token provider, a function that obtains the token from the SWA Agent. This adds a third-party SPIFFE library. Python has the `spiffe` package, but providers aren't offered in every language, so a later rewrite would need to check support.

*Client.* The provider and four IDs go into `WorkloadIdentityCredentials`:

```python
import os
import anthropic
from anthropic import WorkloadIdentityCredentials
from spiffe import JwtSource

jwt_source = JwtSource()  # uses SPIFFE_ENDPOINT_SOCKET


def fetch_jwt_svid() -> str:
    svid = jwt_source.fetch_svid(audience={"https://api.anthropic.com"})
    return svid.token


credentials = WorkloadIdentityCredentials(
    identity_token_provider=fetch_jwt_svid,
    federation_rule_id=os.environ["ANTHROPIC_FEDERATION_RULE_ID"],
    organization_id=os.environ["ANTHROPIC_ORGANIZATION_ID"],
    service_account_id=os.environ["ANTHROPIC_SERVICE_ACCOUNT_ID"],
    workspace_id=os.environ.get("ANTHROPIC_WORKSPACE_ID"),
)
client = anthropic.Anthropic(credentials=credentials)
```

The rule and service account variables carry the IDs of the new resources.

*Exposure.* Whoever can fetch this workload's JWT-SVID can call the Claude API under its identity. We therefore limit which processes can reach the SWA Agent socket.